Searching broadly is fine for a gardening advice bot, apart from one spammy site that clutters results. Opening pages is another matter: the developer wants full text pulled only from the company's own seed catalog. A single shared site list cannot express both wishes.

Claude Managed Agents (beta header `managed-agents-2026-04-01`) gives every web tool a list of its own. In the `configs` array of the agent toolset, a `web_search` or `web_fetch` entry takes one of two lists. With `allowed_domains`, the tool reaches those hosts and nothing else. With `blocked_domains`, the tool never reaches the named hosts. An entry sets one list or the other, not both.

```python
{
    "type": "agent_toolset_20260401",
    "configs": [
        {"name": "web_search", "blocked_domains": ["spam.example.net"]},
        {"name": "web_fetch", "allowed_domains": ["seeds.example.com"]},
    ],
}
```

In this Python toolset, search avoids one host while fetch is confined to the catalog.